In the Common Room plugin, the `generate-account-plan` command begins with full account research. It tells Claude to follow the plugin's account-research skill to produce a complete account overview. Claude is to pull all available signals of three kinds: first-party (product), second-party (community) and third-party (intent). Alongside those signals it gathers CRM data, scores and RoomieAI research. The plugin is partner-built and lives in anthropics/knowledge-work-plugins.